**Adding or fixing a resource NgModule in a Form.io Angular workspace**

When an Angular workspace already has `FormioAppConfig` wired into its `AppModule`, a developer may need to add a resource NgModule, regenerate one, or repair one. The Form.io plugin in the Claude marketplace has an extension sub-skill, explicit to Angular, for this work on one such module. Its name is formio-angular-resources.